**Someone told me Adaptavist uses Claude internally as well as selling services around it. True?**

That matches what The Adaptavist Group says about itself. In its Claude Marketplace listing, it states that it is a Select partner in the Claude Partner Network and also a Claude customer. The company says it helps enterprises move from AI experiments to governed, production use of Claude, connected to tools their teams already use, such as Atlassian, GitLab and AWS. Adaptavist was founded in 2005 and says it serves half the Fortune 500.